**Claude Code is telling me `No workspace ID found` and mentions a `workspaceId` constructor option. I'm not writing any code, so where would I even pass that? I'm on Claude Models on Google Cloud (Anthropic managed).**

You can disregard that part of the message. The `workspaceId` constructor option is meant for developers who call Anthropic's SDK from their own code, not for Claude Code users.

The fix in Claude Code is to set the environment variable `ANTHROPIC_GOOGLE_CLOUD_WORKSPACE_ID` to your workspace ID, which starts with `wrkspc_`, and then restart Claude Code. One place to set it is the `env` block of your user settings file, `~/.claude/settings.json`, next to the other two provider variables. Substitute your own project ID and workspace ID:

```json
{
  "env": {
    "CLAUDE_CODE_USE_ANTHROPIC_GOOGLE_CLOUD": "1",
    "ANTHROPIC_GOOGLE_CLOUD_PROJECT": "my-project-id",
    "ANTHROPIC_GOOGLE_CLOUD_WORKSPACE_ID": "wrkspc_01ABCDEFGHIJKLMN"
  }
}
```